Hana is a data analyst who writes Python comfortably but has never hand-written a formal description of a function's inputs. She wants Claude on Amazon Bedrock to call her report-building function, and her first attempts at typing the nested structure from scratch stalled.

What she needs is a JSON schema, which tells Claude what arguments a tool function expects, and a simple four-step method produces one for any function:

1. Write a dictionary of all the function's keyword arguments with sample data.
2. Convert the dictionary to JSON, mainly by changing Python's `True` to `true`.
3. Paste the JSON into a free online "JSON to JSON Schema converter", generate the schema, and remove any `$schema` declarations.
4. Add a detailed description to each property.

The fourth step is the most important one, because the descriptions help Claude understand exactly what each argument does.